Omar's parser rejects any field it does not recognize. He builds platform tooling for a retailer and assumed that, after registering a token provider with Anthropic, the signing-key part of the reply would hold nothing but a type label.

He is calling Create Federation Issuer, the beta Claude API endpoint (`POST /v1/organizations/federation_issuers`) for trusting an OIDC issuer in workload identity federation. The `jwks` object describes how the issuer's signing keys are obtained, and in the example response a `discovery` type comes with two more fields, shown here with placeholder values:

```json
"jwks": {
  "type": "discovery",
  "ca_cert_pem": "ca_cert_pem",
  "discovery_base": "discovery_base"
}
```

Omar should add `ca_cert_pem` and `discovery_base` to his model of the discovery shape. The other shapes are `explicit_url` and `inline`. The endpoint takes an OAuth access token with `org:admin` scope and refuses Admin API keys.